A data engineer had connected Claude Code to an MCP server, a program that connects to Claude through the open MCP standard. Her server loaded a large database catalog before it could answer, so it was slow to come up. She had taken to trimming the catalog by hand, hoping the server would be ready before Claude Code gave up waiting.

A setting in Claude Code addressed this directly. Version 0.2.41, released on April 2, 2025, made the startup timeout for MCP servers configurable through an environment variable named `MCP_TIMEOUT`. The startup timeout is how long a server is given to start. By setting `MCP_TIMEOUT` in the environment where she ran Claude Code, she could choose that limit instead of shrinking her data. To confirm that her installation included the change, she could run:

```
claude --version
```